A drug trial protocol with dose modifications needs to say when treatment ends permanently, as opposed to being held or reduced. Five triggers serve that purpose. The participant or investigator may decide to stop. A toxicity may outlast the maximum hold period. A life-threatening toxicity from a list written into the protocol may occur. The lowest dose level may prove intolerable, or Grade 4 toxicity may return after reduction. Anthropic's clinical-trial-protocol skill (anthropics/healthcare repository) gives Claude these five for Section 6.2, Dose Modifications.